**Endpoints of the MCP Registry REST API**

The MCP Registry REST API (in preview, base URL `https://registry.modelcontextprotocol.io`) supports three endpoints:

- `GET /v0.1/servers` lists all servers.
- `GET /v0.1/servers/{serverName}/versions` lists all versions of one server.
- `GET /v0.1/servers/{serverName}/versions/{version}` gets a specific version of a server, and accepts the special version `latest` to return the latest one.

Aggregators, the downstream services that copy registry data and add value to it, will most likely scrape the first of these, `GET /v0.1/servers`.